**Matching a registration that uses `/callback`**

Suppose a Client ID Metadata Document registers `/callback` as its redirect path, while the browser client defaults to `/oauth/callback`. The mismatch is fixed by changing the path alone, since the origin always follows the page and the new path has to be same-origin. After the change, `<origin><path>` is the URI that gets sent and listened on. In the MCP Inspector web client, the control sits at Client Settings → OAuth Redirect → Callback path, and `client.json` stores it under the key `oauthCallbackPath`.